# Runbook: plugin creation errors grouped by the action they call for

This runbook covers `POST /v1/organizations/plugins`, the Plugins API endpoint that creates an organization-owned plugin in a Claude Enterprise organization. A marketplace is the collection that holds the plugin, and the request selects it with `marketplace_id`.

**Fix the upload**
- `400` can mean that the upload breaks the upload requirements.
- `413` means that the request body exceeds 200 MB.
- `409` `skill_name_taken` means that the plugin is headed for the library marketplace and one of its skills shares a name with an organization skill. Rename the skill, or remove the organization skill in claude.ai.

**Fix the destination**
- `404` means that `marketplace_id` is not one of your organization's marketplaces. Copy the ID from `GET /v1/organizations/plugin_marketplaces`.
- `403` is returned when the ID belongs to a member's personal marketplace.
- `400` also appears when the marketplace is synchronized from Git or already holds 1,000 plugins. Use another `manual` marketplace, or change the repository instead.

**Wait and retry**
- `409` without an `error_code` signals a same-name upload to the same marketplace in progress, or a name held by a plugin that this API does not list. Back off and retry. After more than a few minutes, change the manifest `name`.

**Check first**
- `409` `plugin_name_taken` says the marketplace already has that name. If your earlier attempt might have created the plugin, establish whether it was stored. Add a version to `details.plugin_id` only when it is the plugin you intended to update, since another person might have made it. Otherwise, or when the field is absent, change the manifest `name`.
- After a `5xx` other than `registration_pending`, the plugin might exist. Establish whether the upload was stored.

**Do not resend**
- `503` `registration_pending` means created but not fully registered. Upload the same files as a version of `details.plugin_id`.